**Q: What can Windsor.ai for Social Media change on a YouTube channel?**

Four groups of changes are listed for YouTube in Windsor.ai for Social Media, a connector in the Claude marketplace. It can upload videos. It can reply to comments and moderate them. It can edit titles, descriptions, tags and privacy. Finally, it can add videos to playlists or remove videos from them. As an example, you could ask Claude to upload a video, revise its description and tags, and add it to a playlist. The connector's listing says that Claude asks you to confirm each change before it runs.